**Onboarding letter: what to know before you touch our effort-switching code**

Welcome to the team. Your first tickets involve per-message effort, so here is the background.

Our chat product keeps long conversations with Claude and lowers effort for routine follow-ups. It appends a `role: "system"` message with empty `content` and the new level in `output_config.effort`. The top-level effort value never changes, which keeps the cached prefix matching.

Treat the feature as beta everywhere. Every platform that has it exposes it through the Messages API with beta status, and only for select models. When a customer asks whether it works for them, find out the platform, the hosting option and the model before you answer. The lists differ a good deal in length. The Claude API, Claude Models on Google Cloud and Microsoft Foundry (hosted on Anthropic) have ten models each. Claude Platform on AWS has eight, Amazon Bedrock (`bedrock-runtime`) six, Microsoft Foundry (hosted on Azure) five, and Amazon Bedrock three.

You will notice a special case in our request builder. Most platforms receive `mid-conversation-output-config-2026-07-01` as a beta header. Amazon Bedrock (`bedrock-runtime`) is the exception: there we place that string inside the `anthropic_beta` array of the request body. Please don't merge the two code paths.

Finally, our background workers run on Managed Agents, and none of the above carries over to them. Managed Agents has no per-message effort support. When a worker session needs a particular effort level, we override the agent's model settings for that session, so look there, not in a message list, when a worker ticket mentions effort.